**Avoiding an accidental extra VPC**

An AWS account limit on VPCs, plus cleanup that the onboarding guide calls annoying, is why developers of Anthropic's riv2025-long-horizon-coding-agent-demo repository, the archived Long-Horizon Coding Agent Demo, take care not to create one by accident. Setting `VPC_ID` in `Makefile.local` and deploying with `make deploy-infra` handles this automatically. Anyone running CDK directly must add `-c vpcId=<YOUR_VPC_ID>`, since a new VPC is created whenever a deploy omits `vpcId`.